**What assertion should my test make when comparing accumulated Managed Agents deltas with the final message? Equality failed once.**

Assert a prefix, since equality is not promised. In Claude Managed Agents (beta), if you concatenate a preview's deltas in arrival order, keyed by `(event_id, index)`, the result is guaranteed to be a prefix of `content[index].text` in the buffered event. It can be shorter than the full text, because deltas might be shed under load.

In Python, with `message` as the buffered `agent.message` and `preview` as your map of joined text:

```python
assert message.content[index].text.startswith(preview[(message.id, index)])
```

For a user, this means a preview may stop early, but what it shows matches the beginning of the final block. Render the buffered content when it arrives to display the rest.